**Disable plugin** turns off an installed Cowork plugin as a whole. You find it by opening the installed plugin, where you can also review its skills, connectors, agents, and hooks. Connectors, the MCP servers that link Claude to external services, have finer control: each one is connected or disconnected individually from the plugin's **Connectors** tab.